**Q: A colleague says every bootstrap config change forces a Claude Desktop restart. True?**

No. Several settings from a bootstrap server (the endpoint that returns each user's configuration) apply without a restart, once a background re-check and a second check about 30 seconds later agree on the new values. They include:

- The banner, the display name, the token limit, `relaunchEnforcementHours`, and `configRecheckIntervalMinutes`
- In Claude Desktop 20.3155.0 or later, the egress allowlist
- In Claude Desktop 20.10192.0 or later, a change to `autoModeEnabled`, and turning on `artifactsEnabled`, `artifactsDesignEnabled`, or `artifactsSlidesEnabled`

One exception matters when you bundle edits. If the same response also changes a setting that needs a restart, such as an inference credential, a feature that you turn on waits for that restart.